Retrieval-augmented generation (RAG), as taught in the Claude Academy course "Building with the Claude API", rests on three ideas. Text is converted to numbers, and those numbers are called embeddings. The embeddings are stored efficiently. When a user asks a question, mathematical similarity between the numbers is used to find the content that is relevant to what was asked.